# Reasoning that Claude can't read gets worked out again

Take earlier thinking away from `claude-sonnet-5-5` or another preserved-thinking model and it may use more output tokens to rebuild those conclusions. The prompt cache suffers too, becoming invalid from the position of the first removed block through everything after it, and latency and output quality may be affected. Evals on your own traffic should come before any reliance on this trade. These are the costs of having the Claude API drop invalid thinking blocks through `thinking.block_binding.prefix_mismatch_behavior: "drop_block"` (beta `thinking-binding-controls-2026-08-01`).